Months into maintaining a customer support agent, a new team member at a software company asks who approved folding one of the old subagents and whether anything was unresolved at the time. If the team used the "Single loop plan" template, `skill/templates/PLAN.md` in Anthropic's single-agent-loop-kit, the answer is at the bottom of that change's block. Every block in the Changes section ends with two lines:

```
- Decision (who, when): keep / fix / revert
- Left open after the decision:
```

The first gives one of three outcomes, keep, fix or revert, along with who decided and when. The second lists what remained open afterward. The outcome also affects later comparisons, because each variant is compared with the last one that was kept, and a reverted variant is skipped.